A company on the Claude Team plan that wants its Identity Provider (IdP) to control who joins can use Just-in-time (JIT) provisioning, but SCIM directory sync is closed to it. The same limit reaches any Claude Console organization joined to that Team plan's parent organization. Both options are open to Enterprise plans, and to a Console organization that either has a parent organization of its own or is joined to an Enterprise parent organization.